**A long import chain can stop a Claude Code mod from loading**

Two things can prevent Claude Code from linking a mod's hooks module: an overly long chain of imports, or code with very deep nesting. The file named in the error is only the starting point, since the cause may sit in any file reachable through its imports. Cut down the chain or flatten the deepest code, and leave the repair to the author when the mod isn't yours. The `hooks module did not load:` line reports this as `the engine ran out of stack linking the file and its imports`.